Some HubSpot leads have no company attached, which leaves no industry or size to score. If Apollo or Clay is connected as a lead-data connector, those two values can be filled from the lead's email domain. Because the lookup is metered, Claude must first report the number of rows and the cost in credits, then wait for the owner's yes, which covers that run only. The enriched values stay out of the CRM. These conditions govern the enrichment leg of lead-triage, a skill in Anthropic's small-business plugin.